Every candidate prompt for a bird-sighting journal's species-labeling feature passes almost every test, which makes its developer suspicious. She suspects that the scoring would approve nearly anything the Claude API returned.

A null-baseline run settles the question. It feeds the eval harness, the code around the model call, input that is known to be bad, and it is supposed to fail. The bad input can be empty output, a constant answer, or the majority class, which is the most common label in the case set. She might answer "robin" to every case and push that through the whole pipeline.

If the null baseline doesn't fail, the grader (the function that turns an output into a score) is too lenient, and the high pass rates cannot separate her prompts. The run belongs before the first full pass.